To let Claude reach a firm's terminals, research platforms and document stores, Claude for Financial Services (anthropics/financial-services) uses MCP servers, and a provider may ask for a subscription or API key before granting access. The repository defines these servers in one file, `plugins/vertical-plugins/financial-analysis/.mcp.json`, which belongs to the core financial-analysis plugin; the remaining plugins share them from there. In the repository's vocabulary, these MCP servers are called connectors.